During code review, a site reliability engineer notices that a colleague's Terraform configuration remembers a role by its readable name. She asks whether that name can be trusted to stay the same next year.

The configuration uses the `anthropic_rbac_roles` data source from the Anthropic Terraform provider, which lists RBAC (role-based access control) Roles. In each item, `display_name` is the name of the role. For a built-in role, meaning one that Anthropic provisions, it is Anthropic's name for the access that the role grants.

The provider's documentation warns: "Anthropic may change this name, so to keep a lasting reference to a role, store its `id`." A reference based on the name could stop matching after a rename. Her colleague should save the role's `id` attribute and treat `display_name` as a label for people to read. The provider is in public beta.